With a member's User ID stored in `$USER_ID` and an API key stored in `$ANTHROPIC_API_KEY`, one curl command removes that member from the organization through the Claude API:

```bash
curl https://api.anthropic.com/v1/organizations/users/$USER_ID \
    -X DELETE \
    -H 'anthropic-version: 2026-10-21' \
    -H "Authorization: Bearer $ANTHROPIC_API_KEY"
```

The key travels after the word `Bearer` inside the `Authorization` header, while the ID forms the end of the URL. This `DELETE` request invokes the beta endpoint called Remove User.